**The admin CLI printed `export ANTHROPIC_BASE_URL='http://127.0.0.1:8400'` for my self-hosted Claude Managed Agents server. Do I copy that same value into each session's worker container?**

Not that value. `http://127.0.0.1:8400` is the quickstart stack's address, and it works for workers running directly on the machine that hosts the stack. A session's container can't reach the server there.

`ANTHROPIC_BASE_URL` is the variable from which the SDK and the `ant` CLI read the server's address. In the container where `ant beta:worker run` executes, it must hold an address of your server that is reachable from that container. Picking such an address is one of three changes for production workers, along with leaving out the environment key and passing the work item's secret.